On a Wednesday afternoon in UTC, the newest Claude cost figures that an organization can retrieve cover Tuesday, and Tuesday's total may not yet be complete. Wednesday itself is absent until the UTC day is over, and no option splits either day into hours. This follows from how `/v1/organizations/cost_report` works: the cost endpoint of the legacy Usage and Cost API, supported for Claude Console organizations, offers daily `1d` buckets and nothing smaller.